**Design note: added keys and replacement keys in the Access Transparency log**

Anthropic's Access Transparency log (beta, read through the Compliance API) signs checkpoints, the statements that commit to all log entries so far. Its signing keys can change in two ways, and a verification pipeline should handle each one.

**Common ground.** The documentation's "Published key fingerprints" table records every key that signs checkpoints. Because it is kept apart from the API, a key cached from `GET /v1/compliance/transparency_log/keys` or pinned in tooling can be compared with a reference that the serving path has no means to change. A planned new key gets its row at least 30 days ahead of its first signature.

**A key added beside the current one.** The `ml_dsa_65` key `acf4766b`, fingerprint `acf4766bb0f726acbfadbd97c1234eaafdc2ff8442dbc7e56f4b8ac8528d336a`, works this way. Starting 2027-02-05 it signs together with the ECDSA key `1dff5fe4`, so checkpoints go from one signature to two. It enters the endpoint's `log_keys` array when it starts signing.

**A key that replaces the ECDSA key.** In a planned rotation, `log_keys` lists the incoming key during the announcement period as well. The replacement then happens on a single switch date:

- Signing moves to the new key.
- A release of the `axt-verify` verification tool carrying that key is published.
- The latest checkpoint of every organization is reissued under it, even where the log has not grown.

**Scheduling.** Operators of `axt-verify` upgrade on the switch date itself, and a release without the active key exits with status `1` until the matching release runs. Maintainers of a custom verifier load the new fingerprint and its switch date in advance.